A meal-kit company's support service replays recorded HTTP traffic in its tests with `vcrpy` and reports errors through Sentry. Both tools work by patching `httpx`, and dozens of the service's own modules import it too. The developer upgrading to the `anthropic` Python SDK 1.x would rather not rewrite every import.

Version 1.x uses `httpx2`, the maintained fork of `httpx`, and objects exchanged with the SDK must come from it. The alternative to editing imports is one call placed at the top of the application's entry point:

```python
import httpx2

httpx2.alias_httpx()
```

The alias also covers instrumentation and mocking libraries that patch `httpx`, such as `respx`, `pytest-httpx`, `vcrpy`, OpenTelemetry and Sentry. Because this code imports `httpx2` directly, the project declares `httpx2>=2.0`. Choosing between the alias and individual import edits is a decision for the project's owner.